**Why a trust policy edit may not take effect right away**

After you change the trust policy of an AWS role connected to Claude Tag through federated agent access, Claude may keep working with the role for a while. Credentials issued earlier stay in use until Claude signs in again, which it does shortly before they expire, or within roughly five minutes when AWS continues to return 403. A related sign in CloudTrail is one session containing traffic from multiple threads. Both effects come from credential reuse, in which one agent's AWS credentials serve its requests for as long as an hour.